**Where Zoom Team Chat sample bots keep credentials and settings**

Authentication in Zoom's Team Chat samples draws on five variables: `ZOOM_CLIENT_ID`, `ZOOM_CLIENT_SECRET`, `ZOOM_BOT_JID`, `ZOOM_VERIFICATION_TOKEN` and `ZOOM_ACCOUNT_ID`. A sample that uses a third-party API adds a key such as `ANTHROPIC_API_KEY` or `UNSPLASH_ACCESS_KEY`, if applicable. Two further lines configure the server:

```bash
PORT=4000
NODE_ENV=development
```

The Team Chat samples reference of the Zoom plugin, in Anthropic's knowledge-work-plugins repository, reports that every sample keeps such values in a similarly structured `.env` file.